# How to iterate on plugins and prompts in Claude Code

These steps use features from Claude Code 2.1.261, 2.1.265 and 2.1.267.

**1. Load a whole folder of plugins.** Since 2.1.265, `--plugin-dir` accepts a folder that contains several plugins. The folder name below is an example.

```bash
claude --plugin-dir ./my-plugins
```

Every child folder that has a manifest loads. Adding or removing a child folder while Claude Code is running is picked up.

**2. Turn off the prompt snapshot while editing prompt text.** Version 2.1.267 added this option:

```bash
claude --system-prompt-snapshot off
```

The system prompt is then rendered anew for each request, and the prompt recorded for the conversation is not reused. The same release made subagents and sessions launched with `--system-prompt` or `--append-system-prompt` record their system prompt and tool definitions a single time, which keeps the prompt cache more stable.

**3. Move a large subagent prompt into a file.** When the text is too big for the command line, use `--append-subagent-system-prompt-file`, available from 2.1.261, and Claude Code reads the subagent system prompt from the file.

**4. Prune skills.** Run `/skill-doctor` (2.1.261) to list the loaded skills that go unused, together with their cost in context.

**5. Start in a worktree if needed.** On large repositories, `--worktree` starts faster from 2.1.265 because the new worktree is checked out in parallel. The parallel checkout requires git 2.32 or later.

Remote MCP servers that need sign-in also behave differently from 2.1.265: Claude Code holds off registering an OAuth client with them until you actually authenticate.